**`async_tools` as the cause of a spurious refusal**

`async_tools` appears in the response for a Claude Managed Agents deployment, and some versions of the Anthropic CLI before 2.18.0 read that field as an edit. On those versions, `ant apply`, the command that syncs resource files, can refuse a deployment that nobody changed. Updating `ant` to 2.18.0 or later is the remedy. Check the installed version, and rerun the install script (Linux, WSL and macOS) to upgrade:

```sh
ant --version
curl -fsSL https://platform.claude.com/install/ant.sh | sh
```